An Admin API key can make every request that manages organization webhook endpoints, the URLs where Anthropic sends events about your organization (beta on the Claude API). Two other kinds of credential are accepted as well: an access token with the `org:admin` scope, and a personal or service account key scoped to the organization. One exception applies to tokens. An `org:admin` token that is scoped to a workspace other than your organization's default workspace can't make any of these management requests.